**Q: My calendar is packed, so before I block off time: how long is the Claude Code: Foundations webinar, and what ground does it actually cover?**

Anthropic's "Claude Code: Foundations" webinar takes one hour and covers three things. First, it goes from a cold install of Claude Code to a fixed bug. Second, it shows how to teach Claude the rules of your codebase. Third, it shows how teams scale a single agent into a fleet. In Anthropic's words, "In one hour, we'll go from a cold install to a fixed bug, teach Claude the rules of your codebase, and show how teams scale a single agent into a fleet."